**Decision record: model and tools for a research agent in a CMEK organization**

**Context.** We are building a research agent with Claude Managed Agents (beta) on Claude Platform. The organization uses customer-managed encryption keys (CMEK), so covered data at rest is encrypted with our key. The agent searches the web, runs code, calls an outside service with an OAuth token, and uses structured outputs.

**Decision 1: model.** We will not use Claude Fable or Claude Mythos models for the steps that need structured outputs. In a CMEK organization the feature, including `strict: true` on tools, is turned off for those models. On other models it works, and its data at rest is encrypted with our key.

**Decision 2: tools.** We will use web search, web fetch, and code execution. Our key encrypts whatever they store at rest, plus MCP and tool configuration. Adding bash, text editor, computer use, browser use, MCP connector (beta), advisor tool (beta), or context management (beta) later would keep the same coverage for stored tool data.

**Decision 3: agent state.** We will keep long-lived notes in memory stores (beta). Our key covers the stores, their memories, and memory versions. It also covers agent configurations, environments, webhooks, sessions and their events, and dreams (research preview).

**Decision 4: credentials.** The OAuth token goes into a vault credential.

**Consequences.** The token's value is the exception within Managed Agents data: vault credential values such as OAuth tokens and client secrets are encrypted with Anthropic's key. They are write-only, so no code of ours may expect an API response to return the stored value.